**Q: My connector needs the user's API key for a third-party service. I was going to add a text field to an MCP form and let Claude hide the characters like a password box. Will that work?**

It won't, for two reasons. The Model Context Protocol (MCP) specification forbids secrets in an elicitation form, and in a chat conversation Claude doesn't mask form fields on screen. Elicitation, the way a server asks the person for input during a tool call, offers a second request type: a link that the person opens in their browser. On specification version 2026-07-28, use a link request for anything secret, such as a password or an API key, and collect the value on your own page.